Swapping models looks like a one-line change to the developer of a brewery's supply-ordering assistant, who wants Claude Opus 5.6. The brewery has legacy zero data retention (Legacy ZDR), and he expects it to cover the new model too.

Claude Opus 5.6 is a Covered Model, which requires 30-day retention unless the organization qualifies for zero data retention, and not every Legacy ZDR organization is eligible. The route depends on who is asking. Platforms that offer Claude to their own customers, organizations using Claude through a cloud provider, and organizations with an Anthropic account team ask their account team to confirm eligibility. An organization with no account team applies in the Verification Portal, unless it already qualifies for Enterprise Frontier Safeguards (EFS); not every applicant is approved.

These routes don't apply to requests that use EFS or to apps that use App Attest.